The help desk at a hospital software vendor gets a ticket: "Claude Code won't start on my machine." Nadia, the administrator, has no details, and she also suspects that some laptops take their policy from the wrong place.

The OpenTelemetry event `claude_code.managed_settings_resolved`, available in Claude Code v2.1.274 or later, is meant for this work. It records the managed settings each session resolved, and administrators use it for three searches:

- Machines running on an unexpected managed source, visible in `managed_settings.sources`.
- Machines whose policy helper is failing, since the event carries the helper's state.
- The reason a machine refused to start, given in `error.type` on refused events, with values such as `"helper_failed"` or `"policy_invalid"`.

Nadia may not find an event for every ticket: an interactive session in an untrusted folder doesn't export the refusal event.